A developer building a property-listing tool works on a Windows laptop, while her agent's commands run on the company's Linux server. She wants Anthropic's command-line tool on the laptop to start sessions. After signing in from a Linux shell on the laptop, she runs her script from the Windows side, and it doesn't find her sign-in.

The tool is the `ant` CLI, which can create sessions and read queue stats for self-hosted sandboxes in Claude Managed Agents (beta). On Windows you can install it inside Windows Subsystem for Linux (WSL) using the curl command, then check the result:

```bash
curl -fsSL https://platform.claude.com/install/ant.sh | sh
ant --version
```

Her symptom has a simple fix. When you sign in with the CLI inside WSL, your code should run inside WSL as well so that it finds the sign-in. She moves to the WSL shell and runs the script there.